**Q: A teammate told me the 1080p container size for Zoom Web SDK video only applies to speaker view, not gallery. Is that correct?**

Your teammate has it right. The HD Video Resolution guide in the partner-built Zoom plugin (Anthropic's knowledge-work-plugins repository) marks its 1920 × 1080 recommendation for 1080p as speaker view only. For 720p it recommends a 1280 × 720 container in speaker view and at least 720 × 411 in gallery view. The guide writes the three sizes as follows:

```javascript
// For 720p in speaker view
const speakerContainer = {
  width: 1280,
  height: 720
};

// For 720p in gallery view (minimum)
const galleryContainer = {
  width: 720,
  height: 411
};

// For 1080p (speaker view only)
const fullHDContainer = {
  width: 1920,
  height: 1080
};
```